Coaches who use a debate prep app on visionOS 27 ask to review which topics Claude looked up during a practice round. So far the developer has been prompting Claude to recite its searches at the end of each answer.

The conversation already records them. Claude for Foundation Models, the beta Swift package that makes Claude available in Apple's Foundation Models framework on the OS 27 betas, provides `session.transcript.claudeServerToolActivities`. It lists every call in the conversation to a server tool, meaning web search, web fetch, or code execution run on Anthropic's infrastructure. Each item is a `ClaudeServerToolActivity`, and its `content` describes the call. For a web search, that includes the `query` and, after they arrive, the search results.

```swift
for activity in session.transcript.claudeServerToolActivities {
  if case .webSearch(let search) = activity.content {
    print(search.query)
  }
}
```

The `session` is the round's `LanguageModelSession`.